Priya builds an internal dashboard that shows a colored badge for each coding agent her team has launched. Her current trick is to guess from the age of the last message, so an agent recovering from an error looks the same as one that has finished.

The Claude API's Managed Agents beta reports session state directly through the List Events endpoint. She can ask for only the four status event types:

```
GET /v1/sessions/{session_id}/events?types[]=session.status_running&types[]=session.status_idle&types[]=session.status_rescheduled&types[]=session.status_terminated
```

`session.status_running` means the agent is actively working. `session.status_idle` means it has paused and awaits user input. `session.status_rescheduled` means the session is recovering from an error state and is rescheduled for execution. `session.status_terminated` means the session has ended, through either an error or completion. Every one of these events has an `id` and a `processed_at` timestamp, so Priya can color each badge from the newest one.